**Q: I only wanted to schedule a task in Claude Code, so why is it complaining about cloud sessions being disabled?**

The `/schedule` command creates cloud scheduled tasks, and it requires cloud sessions. When your organization's policy disables cloud sessions, submitting `/schedule` answers:

```
Cloud sessions are disabled by your organization's policy
```

Older releases were less clear about the cause. Before v2.1.268, the same situation returned `Unknown command: /schedule`, so a teammate on an earlier version can see different text for the same policy block. The web page at claude.ai/code/routines is a fallback for CLI sign-in problems or for being inside a cloud session, and it also depends on your organization's settings and roles allowing scheduled tasks.